The Admin API on Claude Platform includes endpoints for organization admins who automate the management of Developer API keys, the secrets sent with requests to call Claude. List API Keys and Retrieve API Key are two of them. What these endpoints reveal of a key's secret is limited to a partly hidden hint. The full secret is never part of the response, so a script built on them can track keys but cannot read out usable credentials.